A high-school history teacher needs her lesson materials by tomorrow morning, and the editable print pages that Claude set out to make can't be built in her session. The `k12-lesson-plan-creation` skill, published in Anthropic's GitHub repository anthropics/k12-teacher-skills, has a fallback for this. Its file `rendering/claude-artifact.md` normally has Claude put printable pages on a Design canvas.

If Claude can't create the canvas, or can't write to it, the file tells it to make every document a Word file by following `rendering/docx.md`, and not to mention a canvas. The fallback covers the whole lesson, so the teacher would receive Word files for all of her documents. It comes only after a check: reading and writing the canvas's data may need a second tool, and Claude is told to load that tool before concluding that it can't write there.